**Q: I keep seeing "SuiteSkills" mentioned alongside Claude. What is it, and where do I find it?**

NetSuite SuiteSkills is a plugin listed in the Claude marketplace, at claude.com/marketplace/plugins/netsuite-suiteskills. Its listing describes it in one line: "NetSuite skills for insights and workflows across your business." The page carries an "Add to Claude" link and a "What's included" list of the skills that come with the plugin. Those skills cover customers and sales, finance and accounting, inventory and operations, and workforce tasks, and one further skill handles orientation for people who are getting started with SuiteSkills or a connected NetSuite.